A tech lead noticed that Claude Code's reviews of her pull requests had become shorter. The small remarks she used to skim were gone, and she wanted them back for one last polish before a release.

This came from a change to `/code-review`, Claude Code's review command. Claude Code 2.1.348 (December 15, 2026) changed it, in the terminal and in the cloud, to look for missed bugs and hide minor findings. The change applies on Opus 5.5 and on Fable below max effort.

Two flags show the hidden findings:

```
/code-review --include-nits
/code-review --include-pre-existing
```

For everyday reviews on those models she can run plain `/code-review` and get output focused on missed bugs. Before the release she adds `--include-nits` or `--include-pre-existing` to see what would otherwise stay hidden.